**Q: If a workspace shows up as an entry on a Claude API telemetry destination's list, that means the destination covers it, right?**

Only when the list is an `include` list. A `BetaTelemetryDestinationWorkspace` object, returned by the beta Add a Telemetry Destination Workspace endpoint, records that a workspace is on a destination's workspace list, and its meaning follows the list type. Under `include`, the destination covers the workspace named in the entry. Under `exclude`, the reading flips: the destination covers every workspace except the one named in the entry. Seeing an entry is therefore not enough to tell whether that workspace's spans reach the destination. You also need to know whether the destination's list is `include` or `exclude`.